The built-in browser in Claude Cowork is a web browser that is part of the Claude Desktop app. It opens in the side panel next to a task whenever that task involves a website. Inside the panel, Claude opens sites, reads pages, clicks, types and fills forms, and the user can watch without switching windows. Links in the task transcript open in that same panel. The feature is rolling out gradually on Pro, Max and Team plans, and on Enterprise plans where an owner has enabled it.